**Q: The cheapest Claude model always gives the lowest bill, right?**

No, not according to Anthropic's August 2026 guide to cost visibility and control in Claude. The guide says that assigning complex reasoning to a less expensive model often makes the finished task more expensive, because that model burns tokens on retries and needs more human correction. The mistake also runs in the other direction: a frontier model put on basic document processing means paying for capabilities the task never uses. Anthropic's advice is to match the model to the work, separating tasks that are hard and need judgment from tasks that are simply large volumes of straightforward work.